**As I understand it, kicking off a cloud recording in the Zoom Video SDK for Web is meant for the host. Have I got that right, and can a recording be paused?**

That is right. On `RecordingClient`, the feature client for cloud recording, `startCloudRecording()` is marked as a host action. Pausing is supported: `pauseCloudRecording()` pauses the recording, `resumeCloudRecording()` picks it up again, and `stopCloudRecording()` stops it. To follow what happens, subscribe to `recording-change`, which fires when the recording state changes and delivers `{state: RecordingStatus}`. Individual recording has its own event, `individual-recording-change`, whose payload is `{state, userId?}`, with `userId` optional.